**I migrated a service to Claude Opus 4.8 and left the `thinking` field out of the request, figuring the model would decide for itself. Is that how it works?**

Leaving the field out means thinking stays off. On Claude Opus 4.8, adaptive thinking is something you opt into, and the request has to say so explicitly:

```text
thinking: {type: "adaptive"}
```

A request without that setting gets no thinking at all. Once you include it, how readily Claude Opus 4.8 starts thinking can be steered with instructions in your prompt, so you can push it toward thinking less often or more often. Check each code path that calls the Claude API, since any request that omits the setting runs without thinking.